**Worked example: 300 scored rows, 342 attempts**

Suppose an eval for an app built on the Claude API has 100 cases and runs each one three times. Each repetition is called a rep, so the run fills 300 (case, rep) slots. The runner writes an attempt count on every result row, and the counts add up to 342. That field puts "attempts run vs attempts scored" in the data. Without it, the gap would appear only on the bill. It also allows retries to be left out of the latency figures.

The 42 extra attempts fall into two groups.

*Thirty were retries after a 429 or 529.* These errors are transient, and the runner handled them correctly: it waited with jittered backoff (a delay with randomness added) and stopped at a capped number of tries. Had it not retried, the errors would have appeared as spurious failures and could have made one variant, or one time of day, look worse. Retrying with no delay would have been worse still, since such a loop multiplies cost invisibly and can turn a single 429 into a torn-down batch.

*Twelve were re-runs of whole cases that had failed.* Nine of them passed the second time. A runner that re-runs cases needs a decision about which attempt's grade lands, and the default is strict, so all nine count as fails. The usage of every attempt is counted, whichever grade lands.

One comparison with outside records remains. Where the provider exposes usage or billing records, the eval's aggregate should be checked against them once. The concern is silent model substitution: a score served by the wrong model measures nothing, and apart from the `model` field of the response, the swap may not surface anywhere else.